**`only_expected_writes` in the support-desk eval**

`only_expected_writes` is a task setting that catches unwanted writes in the support-desk eval of the single-agent-loop-kit. At the time of the as-tool example run on 2026-10-09, tasks t13 to t17 set it and tasks t01 to t12 did not. On t01 to t12, an extra write was seen only through the list that `compare.py` gives of tasks whose writes changed. A second direct check, `forbidden_actions`, applied to t03, t05 and t06.